Setting the beta only on the summarizing call is not enough when compacting older turns of a Claude API conversation and keeping recent ones. The follow-up request, which carries the returned compaction block (the summary) plus the kept turns, has to opt in as well. With the Python SDK, that follow-up looks like this:

```python
response = client.beta.messages.create(
    model="claude-opus-5-6",
    max_tokens=8192,
    betas=["compact-2026-09-04"],
    messages=history,
)
```

Keep-tail compaction is a beta feature, and the header value both calls use is `compact-2026-09-04`.